**Questions and answers: is my Claude API eval able to detect a change?**

*My cases, harness, metrics and grader all pass review. Why check anything else?*
Correctness and resolution are separate properties. An eval for a Claude API application can be sound in all four areas and still be unable to see the effect you care about, which makes it useless for the decision.

*When should I check?*
Check twice: ahead of the first full pass, and once more ahead of round 1 of a hillclimb (repeated rounds of changing a prompt or configuration and re-scoring it). Finding out after several paid rounds is the expensive route.

*Is there a quick estimate of the noise?*
For a pass-rate metric there is. The noise floor is roughly `1/sqrt(n·R)`, with n the number of cases and R the number of reps per case. Two reps over 25 cases give about ±14 points. Two reps over 100 cases give about ±7.

*I want a train set to iterate on and a test set to hold out. How do I divide the cases?*
Divide them at random, stratified by `tags[0]`, the first tag on each case. Baseline score must never decide the assignment, because train and test have to be the same population.

*How do I know the score responds to the thing I am changing?*
Run an off/on test. Suppose the score is meant to depend on a memory store. Turn the store off and confirm that the score falls. Turn it back on and read the transcripts to confirm that it is engaged. The same test applies to a tool or an instruction file. A score that hardly shifts in either direction means that the eval is not measuring the lever you intend to pull.